Injecting instructions through a SessionStart hook is roughly equivalent to using CLAUDE.md, though more flexible and distributable through plugins, according to the README of Anthropic's learning-output-style plugin. That plugin uses the pattern to bring together two output styles with different statuses: "Learning," which was unshipped, and "Explanatory," which is deprecated. The README covers both points under "Migration from Output Styles."